**Q: We just got an NDA involving a country our legal team never set anything up for. How does the NDA triage in Anthropic's commercial-legal plugin handle that?**

The plugin's nda-review skill tells Claude to flag it in the output and to note that the triage may not transfer as written. The triage applies the governing-law and restrictive-covenant positions your team recorded in this file:

```
~/.claude/plugins/config/claude-for-legal/commercial-legal/CLAUDE.md
```

The skill's reason for the warning is that legal rules vary materially by jurisdiction. It names the enforceability of non-competes, non-solicits, fee-shifting and choice of law as examples. The flag applies whenever the NDA involves a jurisdiction outside the team's configured posture.